Cleanup precedes the success check when a background call ends in Anthropic's Python example for async tools on the Claude Messages API. The call leaves both tracking dicts, `running` and `packages`, and only then does the code ask the future whether it raised:

```python
del running[tool_use_id]
package = packages.pop(tool_use_id)
error = future.exception()
```

If `error` is `None`, Claude receives a normal final result. Otherwise the `tool_result` has `"status": "failed"` and the content `f"{package}: {type(error).__name__}: {error}"`. This logic lives in the helper `take_finished`.